**After I tell Claude everything that's changed on our international expansion, how do I know my changes were saved, and does it tell me what to do next?**

The last step of the `expansion-update` skill covers both. This skill belongs to the employment-legal plugin in Anthropic's claude-for-legal repository, and it finishes by having Claude write the updated tracker, the file recording the project's items and their status, and then confirm with a short message:

```
Tracker updated — [N] items closed, [N] still open.
Next priority: [top open item].
```

The first line reports how many items were closed and how many remain open. The second line names the top open item, which is the next priority for that country's expansion project.